A merchandiser at an online bookshop suspects that one title's record in Braze is out of date. She isn't sure which collection of product data holds it, and she would like Claude to help her look.

Catalogs are among the 16 categories of Braze tools that the Braze connector for Claude can access. Its listing in the Claude marketplace names three catalog tools:

```
get_catalogs
get_catalog_items
get_catalog_item
```

The names step down in scope. `get_catalogs` refers to the catalogs themselves, `get_catalog_items` to items in the plural, and `get_catalog_item` to a single item, and the last two differ only by a final `s`. These tools suit her lookup, but correcting the record is another matter. Catalogs are not part of the connector's limited write support, which covers content blocks, email templates, and media library asset uploads.